**What process really starts inside the container when I type `docker compose run --rm setup renew-cert --output=dir:/data`? I'm still learning Compose.**

The process is `/setup renew-cert --output=dir:/data`. Two Compose settings are involved. The `setup` service in an MCP tunnel deployment has an `entrypoint`, which is the program to launch, and a `command`, which holds the `init` arguments. Whatever you type after the service name takes the place of `command`, while `entrypoint` stays as it was. So the `init` arguments are dropped for that run, and the same binary receives the `renew-cert` arguments instead.

This is how server certificate renewal works for MCP tunnels on Claude Platform (research preview) deployed with Docker Compose and programmatic access. Run it from inside `mcp-tunnel/`.